Kwame's script calls Claude through Google Cloud without trouble on a server that uses a service-account keyfile. On his laptop, logged in as himself, its first request fails with an error asking for `project`.

`AnthropicGoogleCloud` in the Anthropic Python SDK needs `project` only when it derives the base URL, and the argument may be omitted if the client can resolve one. It comes from an explicit `credentials=` object that exposes one, such as a service account's `project_id`. Otherwise it is back-filled lazily on the first request from the project that Application Default Credentials (ADC) resolve to: a service-account keyfile, the `GOOGLE_CLOUD_PROJECT` environment variable, or instance metadata. With plain user ADC, an explicit `token_provider`, or credentials without a project, no project can be resolved and the first request raises that error.

Kwame fixes his laptop run by passing `project="your-gcp-project"` or setting `ANTHROPIC_GOOGLE_CLOUD_PROJECT`.